**Claude's forecast memo doesn't sound like ours. How do I improve the draft?**

The numbers are a decent start, but the format is off, and I never know which parts need the closest check.

There is a fix for each problem. For format, find an example you like and drop it into the working folder that Claude reads from. Claude then matches its structure and voice.

For review, ask Claude to mark its own uncertainty by adding this line to your forecast prompt:

```
flag anything you're not confident about
```

The flags tell you where to look first when you go through the draft. The two changes can be used together: the example shapes how the draft reads, and the added line directs your review time.